**Later imports after Merge into existing**

**Merge into existing** in Claude Desktop on third-party (3P) also affects future imports. Once an imported duplicate has been merged, later imports from the same source go into the existing project, and they don't bring files for the duplicate. Two cases still prompt you. For imports from a folder you added, Claude Desktop asks again. For a Claude Desktop export, the kind of export file used to move data from another device, it asks again too, unless you click **Import as my own** every time.